**Q: Porting an environment definition to self-hosted in Claude Managed Agents. Which of my `networking` and `packages` settings carry over?**

Neither does. For an environment of `type: "self_hosted"` in the Managed Agents beta, the whole `config` is:

```json
{"type": "self_hosted"}
```

The `networking` and `packages` settings do not apply to this type. One side effect deserves a check during the port. If your old environment used `limited` networking, its `allowed_hosts` list also applied to the `web_search` and `web_fetch` tools. A self-hosted environment does not limit those two tools. To keep them in check, configure the agent toolset: `enabled: false` switches a tool off, and `allowed_domains` or `blocked_domains` restrict it per tool.